**Q: New to this. I added a user to a Workspace through the Claude API and the reply has a `type` field. Does that change depending on whether the person is an admin or a developer?**

It does not change. In a Claude API `WorkspaceMember` object, `type` is the object type, and for Workspace Members it is always `"workspace_member"`. The person's role is in a different field, `workspace_role`. In this response from Create Workspace Member (`POST /v1/organizations/workspaces/{workspace_id}/members`), the user is an admin and `type` keeps its fixed value:

```json
{
  "type": "workspace_member",
  "user_id": "user_01WxYzAbCdEfGhJkMnPqRsTu",
  "workspace_id": "wrkspc_01AbCdEfGhJkLmNpQrStUvWx",
  "workspace_role": "workspace_admin"
}
```

Read `workspace_role` when you need to tell an admin from a developer.